`aws-external-anthropic` is both the SigV4 service name and the IAM action namespace for Claude Platform on AWS. The platform relies on AWS IAM for access control, so ordinary IAM policy syntax grants or denies specific API actions on specific workspaces. Action names take the form `aws-external-anthropic:<Action>`. This statement allows one such action on all workspaces:

```json
{
  "Effect": "Allow",
  "Action": ["aws-external-anthropic:CreateInference"],
  "Resource": "arn:aws:aws-external-anthropic:*:*:workspace/*"
}
```

Callers also need the STS actions `sts:GetWebIdentityToken` and `sts:TagGetWebIdentityToken`.